Five phrases are listed as triggers for the Windows Meeting SDK material in the partner-built Zoom plugin for Claude: "meeting sdk windows", "windows meeting sdk", "windows meeting bot", "c++ meeting sdk windows" and "custom ui meeting windows". The skill that declares them also carries the setting `user-invocable: false`. It lives in Anthropic's `knowledge-work-plugins` GitHub repository under the name `zoom-meeting-sdk-windows`.